Two rows in a connector usage report can carry the same readable label, and one connector's claude.ai usage may sit on its own row under a readable `connector_name`. Both situations arise in the Claude API's beta Get Connector Usage endpoint (`GET /v1/organizations/analytics/connectors`; Claude Enterprise plan, `read:analytics` scope). The non-unique label is `connector_display_name`, which names rows keyed by an opaque connector id. Expect it to be null if the organization lacks display-name resolution, if the id matches none of the organization's connectors, or if the row's `connector_name` was readable to begin with.